Every morning a production supervisor downloads a report by hand and drags it into his conversation with Claude. He wants that chore gone, but he expects that asking IT for a system login will stall.

The onboarding interview guide in Anthropic's Claude for Manufacturing plugin suggests asking IT for something different: a scheduled report. Its reasoning is that "IT is far more willing to schedule a report than to issue credentials." For that reason the guide calls an export request specification frequently the fastest path to data in the whole build. The specification is a written request listing fields, format, naming, landing path, cadence, window and handling of late records.

The same document solves the supervisor's chore, since it is also the path from a manual, dragged-in file to a scheduled one. A dragged-in file works for a first run, but its cadence is recorded as manual, not scheduled.